**Making a solo-versus-team cost comparison fair**

Comparing the bill of one frontier agent with the bill of an orchestrator-and-workers team means little unless both do equally rigorous work, since an agent that checks one source per fact delivers a lower-rigor product. The Claude Cookbook orchestrator-pattern notebook for Managed Agents fixes the standard in the solo agent's `system` prompt, which includes this wording:

```
For EVERY fact you report, verify it from at least two independent fetches (the authoritative page plus one corroborating source), and re-fetch when two sources disagree. Never carry a fact forward on one source or from memory.
```

Further instructions demand both URLs per fact, explicit flags where sources conflicted, and a closing self-audit confirming two citations per claim.